**Q: `mcpServers` in a subagent definition: does a Claude Code agent team teammate get those servers?**

That depends on the teammate's display mode. A split-pane teammate, which runs in its own pane, gets the definition's `mcpServers` applied under the rules for that field. Those rules also cover a session started with `--agent`. An in-process teammate, which you view through the agent panel, ignores the field and loads MCP (Model Context Protocol) servers from your project and user settings. If an in-process teammate needs a particular server, configure it in those settings instead of in the subagent definition. Agent teams are an experimental Claude Code feature that is disabled by default and enabled with `CLAUDE_CODE_EXPERIMENTAL_AGENT_TEAMS=1`.